# Troubleshooting Thread Errors in the Claude Messages API

A Thread in the Messages API (`POST /v1/messages`) is started with `thread: {"type": "create"}`, and a later request continues it by naming an earlier response in `previous_message_id`. The four errors below all have HTTP status 400, and the code appears in `error.details.error_code`.

## `thread_already_continued`

**Cause:** The response named in `previous_message_id` was continued before. A response can be continued only once.

**Fix:** Use the `id` of the Thread's most recent response.

## `thread_continue_in_flight`

**Cause:** A different request is still continuing from the same `previous_message_id`.

**Fix:** Let that request complete, then continue from the `id` of its response. The alternative is to replay the full conversation with `thread: {"type": "create"}`.

## `thread_fingerprint_mismatch`

**Cause:** Some fields must stay the same across a Thread's turns, and at least one differs from the value stored with the Thread. The error message names every field that differs.

**Fix:** If the change was accidental, send the stored values. If you want the new values, replay the full conversation with `thread: {"type": "create"}`.

## `thread_unsupported_request`

**Cause:** The request uses `thread` together with a request field or an organization setting that Threads do not support. The error's `unsupported` field names it, though that field is not always present.

**Fix:** Change the offending field, or send the full conversation without `thread`.

Two of these errors offer a replay under a new Thread as a remedy, while `thread_unsupported_request` points to leaving `thread` out entirely.